Getting schema-conforming output from the Claude API involves a grammar that goes through compilation and is cached. A developer asks for the enforcement in one place, the setting `output_config.format`. The feature that combines this setting, the schema enforcement and the compiled, cached grammar is named Structured Outputs, and it counts among the platform's advanced features.